This 400 `invalid_request_error` on the Claude API concerns the `fallbacks` field of server-side fallback, a beta feature that retries refusals on another model:

```text
'{model}' does not support the `fallbacks` parameter.
```

The request listed fallback models for a model that has none. Claude Haiku 5.5 is an example of such a model. Remove `fallbacks` from the request and retry in your client.